**How to review supplier payments with Orla Finance Ai Recipes**

Three skills in the Orla Finance Ai Recipes plugin, which is listed on the Claude marketplace, bear on paying suppliers. The steps below show one way to use them together.

1. **Compare each bill with its contract.** Run orla-recipe-bill-vs-contract before a supplier bill is paid. The skill checks the bill against what the contract agreed. It compares unit prices with the contract prices and with any price review clause, looks at extra charges, and tests the arithmetic of the lines and the tax.

2. **Sort the bills by urgency.** Set the minimum balance that you want to keep, then run orla-recipe-bills-due. It covers the bills due this week and what can wait. The skill weighs supplier bills against the cash on hand and your minimum balance, shows which to pay now and which can be held, and reports what waiting costs according to the data.

3. **Check who holds payment rights.** Run orla-recipe-approval-matrix to see who in the company can start a payment, send it and approve it. The same check covers who can change a payee's bank details, book transactions and manage the team. For each proposer, the skill walks through the payment approval rules band by band.

4. **Give or withhold your consent.** The plugin's marketplace listing addresses this point directly: "No skill moves money or sends anything without your yes." By that statement, a bill that orla-recipe-bills-due places among those to pay now is not paid by any skill unless you have agreed.